The Claude Marketplace offered more than 2,000 connectors and plugins at the time Anthropic announced it on September 23, 2026. Anthropic named Atlassian, Google, Microsoft, Notion and Salesforce among those available, and indicated that the list included more. Adding these connectors and plugins is one of the three things that customers can do in the marketplace, and the count reflects what was available on the announcement date.